**Carbone Skill: specific techniques covered**

The Carbone Skill, the official Claude marketplace reference for the Carbone declarative templating language, has a listing that names several particular techniques within its coverage. These are formatter chaining, conditional show/hide blocks, two-row loop declarations and spreadsheet formula placement. The listing also says the skill extends to enterprise features, and it offers aggregation functions as its example of that category.